**Q: Newbie question. My Claude app only reads résumé files and portfolio web pages, and nobody types to it. How could anyone possibly give it instructions?**

Through the material it reads. Files, transcripts, and web pages can carry hidden instructions, so a résumé or portfolio page can contain text aimed at Claude. This is the problem of indirect prompt injection.

For a non-promptable offering on Claude Platform (one whose product enforces limits on what end customers can send or see), the defense has two parts. Follow Anthropic's guidance on indirect prompt injection, and connect only the tools and data that the task needs. If the job is reading résumés and portfolio pages, leave unrelated tools and data disconnected.